**Is adaptive thinking only for the 5-series models?**

*We still run Claude Opus 4.7 and Claude Sonnet 4.6 on the Claude API. I'd heard adaptive thinking needs something newer. True?*

Both of your models support it. On the Claude API, adaptive thinking (Claude deciding per request whether and how long to think) is available on these models:

- **Claude Opus:** 5.6, 5.5, 5, 4.8, 4.7 and 4.6
- **Claude Sonnet:** 5.6, 5.5, 5 and 4.6
- **Claude Haiku:** 5.5
- **Claude Fable:** 5.2, 5.1 and 5
- **Claude Mythos:** 5.2, 5.1, 5 and Claude Mythos Preview

The list is the same for the Messages API and for Managed Agents. Other platforms, such as Amazon Bedrock, have their own lists, so this one holds for the Claude API specifically.